`bill_to: "user_profile"`, set in `billing_policy`, decides who pays when a Linked billing request goes out with an API key instead of the customer's OAuth access token. Paired with the `anthropic-user-profile-id` header, it leaves two outcomes: the request fails, or it bills the customer the header names. The header alone does not give this result. A request with only the header, or with neither, is billed by Anthropic to you, the app developer. The guard also uses the `user-profiles-billing-2026-10-01` beta header, and Linked billing is part of the Claude Platform OAuth beta.